**The MCP Registry**

The MCP Registry, at https://registry.modelcontextprotocol.io/, is where you can browse published Model Context Protocol (MCP) servers. MCP servers extend the capabilities of AI applications such as Claude Desktop by giving them controlled access to resources and tools. After connecting a first local server such as the Filesystem Server to Claude Desktop, you can visit the registry to explore other servers and expand your setup.